Setting `ReviewExpiryDays` is the exception to a rule in Enterprise Frontier Safeguards (beta) customer-owned storage on Amazon S3. Once the bucket and the IAM roles for Anthropic's access exist, four things must stay as they are: the bucket, its bucket policy, the policy on its KMS key, and the roles. Any other change makes Anthropic's checks fail if they find it.